**The new look of the Claude Code VS Code extension in 2.1.339**

The new look of the Claude Code VS Code extension gained several features in version 2.1.339 (December 7, 2026). Suggested tasks let Claude propose a follow-up, which one click starts in a new session. Find came to the chat with Ctrl+F (Cmd+F on macOS). Claude became able to rename its session, on request or when the topic has clearly changed. Forms were added for answering MCP (Model Context Protocol) servers that ask for input.